**Two pull requests behind a new MCP Working Group**

When a concern in the Model Context Protocol (MCP) community is widely acknowledged and calls for coordination, a Working Group can be created through two CODEOWNERS-gated pull requests with different approvers. Maintainers approve the one that adds `docs/community/<name>/overview.mdx`. One Core Maintainer is enough for the charter at `docs/community/<name>/charter.mdx`, and that person should let the other Core Maintainers know. The first list of members is signed off by the group's Lead. These formation steps are those of SEP-2149, created 2025-01-15 and in Final status.